Enrollment links on Claude Platform connect an end customer, meaning a vendor's customer, to Anthropic's application for zero data retention (ZDR). The vendor creates one for the end customer's user profile. Applying from it is limited to an admin of the end customer's Anthropic organization, and a customer without an organization creates one from the link. An end customer that Anthropic approved earlier links the user profile rather than applying again.